**Questions and answers about the reviewer service in openshell-policy**

*What is the reviewer?* In the `openshell-policy` quickstart (anthropics/claude-quickstarts), it is the service that answers network rules proposed for agents blocked in NVIDIA OpenShell sandboxes. Proposals are measured against the ceiling, the signed maximum access for that kind of agent.

*How does it treat a proposal that fits the ceiling?* That depends on `review.mode` in `agentpolicy.yaml`, a setting that matters only where proposals are on. Under `manual` the proposal is logged as "recommend approve", and a person finishes the job with `openshell rule approve`. Under `auto-within-ceiling`, which the demo uses, it is approved provided OpenShell's own risk check also has no findings. Under `claude`, an experimental mode, a reviewer agent receives it and may approve it, reject it with guidance, or escalate it.

*Why do rules named `allow_<host>_<port>` appear when the agent proposed nothing?* OpenShell itself files such a draft each time it denies a connection. The draft covers that host and port with any method and path. Because nobody requested it, the reviewer rejects it with no proof, labels the rejection `gateway_draft`, and does not count it against the session.

*Is the reviewer needed in production?* In the Run phase it is optional. The gateway is configured never to approve anything by itself, so a proposal made with no reviewer running simply waits unanswered. Running the reviewer means the agent hears no immediately, and it also means the circuit breaker works.

*Does a configuration edit take effect right away?* It does not. The reviewer loads `agentpolicy.yaml` only when it starts, so it must be restarted after `proposals: false` is set.